**Two ways to switch on model-to-model advice**

Letting one Claude model consult another during a Claude API request is a beta capability, so the request has to carry a beta flag. Over raw HTTP the flag travels as a header:

```
anthropic-beta: advisor-tool-2026-03-01
```

With the Python SDK, the same string goes into a list, `betas=["advisor-tool-2026-03-01"]`, passed to `client.beta.messages.create(...)`. Either form enables the server-side advisor tool, whose `model` names the advising model while the request's own `model` names the executor that asks for advice.